**Q: What should my MCP tool tell Claude when the backend never answers a write request?**

Tell Claude that the outcome is unknown. When an MCP tool that changes data gets no reply from its API, it can't tell whether the change went through. The error message should say the change may or may not have happened, tell Claude not to retry, and ask Claude to have the person check.

In the MCP Python SDK, a `book_room` tool for meeting rooms words it like this:

```python
from mcp.server.mcpserver.exceptions import ToolError

# inside book_room, when the API didn't reply
raise ToolError(
    "The booking may or may not have gone through. "
    "Do not retry or book another room. Ask the person to check."
)
```

The API may have saved the booking before timing out, in which case a second attempt would leave the person with two bookings.